**Where's the session timeout setting in the Claude Agent SDK? I want runaway agents to stop.**

There isn't one: the Claude Agent SDK has no top-level session timeout, which is a known limitation to plan around when you host it yourself. What you can bound is the number of turns the agent takes before it stops. Set `maxTurns` in the TypeScript SDK or `max_turns` in the Python SDK. The limit is a count of turns, not a duration, so choose the value by how many turns your task should reasonably need.